**Questions and answers on "Measuring AI Fluency at Your Organization," an Anthropic webinar**

**What was the webinar meant to teach?**
Anthropic listed four learning items. The first was what AI Fluency is and why usage numbers alone don't capture it. A simple framework for measuring it came second. Third were lightweight ways for an organization to begin gathering AI Fluency measurements in its own environment, and the last was how to turn the findings into an enablement plan.

**Why would seat counts and logins not be enough?**
According to Anthropic's description of the event, those figures leave open whether people are actually getting good at using AI. That gap matters at the moment the webinar describes, when AI has been rolled out and leadership wants to know if it's working.

**Was the measurement presented as a large project?**
It was not billed that way. The announcement promised to show "how to collect it without a huge lift," and it called the starting methods lightweight. It also promised to cover what to look at beyond usage and what good looks like.

**Who was announced as giving this practical look?**
That was Kristen Swanson, whose title was given as Head of AI Fluency at Anthropic. Her subject was how to measure AI Fluency across an organization.

**For what date and time was it set?**
The scheduled date was October 13, 2026, with a start at 12:00 PM PT and an end at 12:45 PM PT.